**`is_virtual` describes the state before an API request**

`is_virtual`, when it is listed beside changed settings in the `updated_fields` of Claude Tag's `ccr_agent_updated` Activity Feed event, isn't a setting. It says that, before your API request, nobody had stored a setting or attached a Bundle there. It appears for a Slack channel that was set up without settings, for example by Claude's first use, a person adding Claude, or the API. It also appears for a workspace where Claude was never used, unless connecting its Enterprise Grid set it up. The Claude Tag API is a beta for Claude Enterprise organizations only.